**Lots of `null` values came back after I created a Claude API user profile. Did the call half fail?** *I only sent `access_type`, `reference_id` and `country`.*

The call worked; fields you leave unset are returned as `null`. Anthropic's documented example of `POST /v1/user_profiles` sends those same three values, and in its response `name`, `entity_type`, `onboarded_at`, `account_status`, `name_hash` and `email_hash` are all `null`. The other fields in that example look like this:

```json
{
  "metadata": {},
  "programs": { "cyber": null },
  "enforcement_status": "unrestricted",
  "enforcement_actions": []
}
```

Don't fill the gaps with placeholders. A value in `external_user_details` can be replaced later but can't be cleared, so omit what you don't know. The part to store is the `uprof_` ID in `id`.